`.gitignore` gets four entries when an eval from the `/claude-api build-eval` workflow is committed from `.claude/hillclimb/<flow>/` in the recommended way, without transcripts:

```
**/traces/
report.html
state.json
trajectory/
```

These lines keep derived output and bulk output out of the repository. The run transcripts in `traces/` are excluded, and so is `report.html`, which the report builder can regenerate. The runner, inputs and grader are still committed.